The output of the `/seo-audit` skill in Anthropic's marketing plugin includes a technical SEO (search engine optimization) table where each check gets a status of Pass, Fail or Warning, along with details. It also includes a competitor comparison summary table with a Winner column and rows for keyword count, content depth, publishing frequency, backlink signals, technical score and SERP (search engine results page) feature presence.